**I prototype with the `ant` CLI and ship in Python. How do I opt in to thinking between tool calls with a manual budget in both?**

Both go through the Claude API's beta Messages interface and name the `interleaved-thinking-2025-05-14` beta. In the CLI, pass `--beta` and put the request body in a YAML heredoc:

```bash
ant beta:messages create --beta interleaved-thinking-2025-05-14 <<'YAML'
model: claude-sonnet-4-6
max_tokens: 16000
thinking:
  type: enabled
  budget_tokens: 10000
tools:
  - name: calculator
    description: Perform arithmetic calculations.
    input_schema:
      type: object
      properties:
        expression:
          type: string
      required:
        - expression
messages:
  - role: user
    content: "What is 48 times 125?"
YAML
```

In the Python SDK, call `client.beta.messages.create(..., betas=["interleaved-thinking-2025-05-14"])` with the same fields. The header works on Claude Sonnet 4.6 but is deprecated there. It also works on Claude Opus 4.5, Claude Sonnet 4.5 and Claude Haiku 4.5.